Workspace encryption keys, declared as `anthropic_external_key` resources in the Anthropic Terraform provider, are attached by one of three procedures. The procedure depends on the platform that your provider block uses: the Claude API, Claude Platform on AWS, or Claude Models on Google Cloud (Anthropic managed). Where the key lives doesn't decide it. Two rules hold on all three platforms. Anthropic needs to be granted access to the key before you attach it, and once it is attached you can neither detach it from the workspace nor replace it.